**Reading typed text in a Claude Code mod**

A Claude Code mod can receive what the user types either once the line is finished or as it changes. For the finished text, delivered when Enter is pressed, give the `Input` text field an `onSubmit(value)` callback. To react to each change along the way, give it `onInput(value)`. This JavaScript ignores an empty line and redraws after adding a note:

```javascript
Input({
  key: 'new-note',
  label: 'Note',
  onSubmit: async (value) => {
    if (!value.trim()) return
    notes = [...notes, value.trim()]
    $.ui.invalidate('ui.render')
  },
})
```